Players of a tabletop role-playing game ask a rules bot to settle disputes, and each request resends the full 200,000-token rulebook. On Claude Fable 5.2, at the $8 per million tokens (MTok) base input price, the rulebook alone adds $1.60 to every question.

Prompt caching fits this repeated content: the rulebook is written to a cache, and later requests read it at a lower price. Claude Fable 5.2 (`claude-fable-5-2`) charges these rates:

| Operation | Price | 200,000 tokens |
| :---- | :---- | :---- |
| 5-minute cache write | $10 / MTok | $2.00 |
| 1-hour cache write | $16 / MTok | $3.20 |
| Cache read | $0.20 / MTok | $0.04 |

Both writes cost more than ordinary input, so the saving comes from the reads. The read price is 2.5% of base input on Claude Fable 5.2, and that percentage differs on other models.